**The elapsed-time clock for Claude agents**

The elapsed-time clock is a Claude Platform lever for making agent runs finish sooner. It has two parts: telling the model that time matters, and showing it how much time has elapsed. Runs took 7% to 47% less time in Anthropic's tests. The clock is classed as a tradeoff rather than a free win, because the speedup cost a few points of score.